**Triage notes: four feature requests for a long-running agent**

The agent runs on Claude Sonnet 5.6 with threshold compaction, the beta Messages API feature that condenses older context into a summary automatically. Each request below is matched against what the `compact_20260112` edit offers.

**Request A: "Compact after every twentieth message."** *Not available as asked.* Threshold compaction fires on input token count only, because `input_tokens` is the sole trigger type. The closest setting is a token threshold, placed in `context_management.edits` and sent with the beta header `compact-2026-01-12`:

```json
{"type": "compact_20260112", "trigger": {"type": "input_tokens", "value": 150000}}
```

**Request B: "Put the latest messages back word for word after each summary."** *Supported.* Set the boolean `pause_after_compaction` to `true`; its default is `false`. The API halts after generating the summary, which leaves room to add recent messages or instruction-oriented messages before the response continues.

**Request C: "Display the summary in the chat window."** *Declined.* The default summarization prompt on Claude Opus 5.6 and Claude Sonnet 5.6 has Claude exclude values that the system prompt or system messages say not to reveal, preserve the rule guarding each value, and include what the user shared if it is useful. Those instructions are not a guarantee. A summary can still contain confidential values and should not be shown to end users.

**Request D: "Use our own summary prompt, and keep findings from Claude's earlier thinking."** *The two halves conflict.* A custom prompt is set through `instructions`, and with it the following models see only the visible conversation when summarizing:

- Claude Fable 5.2 and 5.1
- Claude Mythos 5.2 and 5.1
- Claude Opus 5.6 and 5.5
- Claude Sonnet 5.6 and 5.5
- Claude Haiku 5.5

Claude Sonnet 5.6 is on that list, so carrying details that exist only in thinking blocks into the summary means leaving `instructions` unset.